An application that ran Claude Sonnet 5.5 with thinking off gets a 400 error from the Claude API once it sends the same request to Claude Sonnet 5.6. The message begins `"thinking.type.between_tools" is not supported for this model.` The cause is the old thinking-off value, `thinking: {"type": "between_tools"}`, which the newer model doesn't accept. The replacement is adaptive thinking combined with `low` effort. To get adaptive thinking, drop the `thinking` field or change it to:

```json
{"thinking": {"type": "adaptive"}}
```